Rafael looks after a shared Claude Code setup for his team. It still contains a `keybindingFlavor` setting that someone added so word jumps would behave like readline, and a colleague has asked him to move word deletion to a different key.

He can stop relying on the setting. In Claude Code v2.1.261 and later, the readline conventions for word boundaries apply on their own: word shortcuts such as `Alt+B` and `Alt+D` treat punctuation as a separator, while `Ctrl+W` deletes back to the previous whitespace. `keybindingFlavor` turned these conventions on in earlier versions, but it is now deprecated and has no effect.

The colleague's request can't be met through the keybindings configuration file. That file has no actions for these editing shortcuts, so they can't be remapped there.